`credentials` in the Claude API TypeScript SDK (`@anthropic-ai/sdk`) lost out to `apiKey` in v0: when a client received both, it sent the key and ignored the credentials object. In v1 the pair is an error, and the constructor throws a `TypeError`. Leave out `apiKey` to authenticate with the object.

```typescript
// v0: used the API key; v1: throws a TypeError
new Anthropic({ apiKey, credentials });

// v1: authenticates with the credentials object
new Anthropic({ credentials });
```